**Q: Once the clinical-trial-protocol skill finishes its Step 4, where do the new sections end up? I'd like to find both the statistics part and the whole draft.**

Look in two places under `waypoints/`. Step 4 of the skill, which lives in Anthropic's anthropics/healthcare GitHub repository, creates a new file named `waypoints/04_protocol_operations.md` and puts Sections 8-11 there: the operational, assessment and statistical material. It then joins all the protocol sections together into `waypoints/02_protocol_draft.md`. The first file therefore has only what Step 4 generated, while the second is the combined draft of every section. Per the skill's README, the result is a preliminary protocol and not an FDA or IRB determination or approval.